**For a Zoom Video SDK app in React Native, I bundle the SDK Key and Secret in the app and create the token on the device, right?**

No. According to the Video SDK React Native preflight runbook in the partner-built Zoom plugin for Claude (anthropics/knowledge-work-plugins), the Video SDK app credentials, the SDK Key and Secret, are stored server-side. The session JWT token is generated by your backend, not by the app. The runbook's credentials check has a third item: the session fields must be resolved before the join. Those fields are `sessionName`, `userName` and the role type. So before joining you need server-held credentials, a backend-issued token and those three session values.